**Q: Surely a long-running agent does better when subagents hand back tidy summaries and the main context stays clean?**

Anthropic argues the opposite for longer-running agents. In its October 22, 2026 article "Building agents: When to fold subagents into your main agent loop," it says shared context produces better answers, and that the context from several different tasks should sit in the main context window. An agent that has seen the result of each earlier step can connect those results. Anthropic says this leads to richer outputs and better insights than a set of summaries handed back by subagents. Sharing context also means fewer context windows and fewer lossy handoffs. The article does still recommend subagents when a single loop shows measurable performance degradation from context bloat.